Every new tool at Priya's company starts with a ticket to the network team: open this port, add that exception, adjust the VPN profile. As the network engineer who receives those tickets, she expects another batch when colleagues ask to link Claude with internal systems.

With desktop extensions in Claude Desktop, that batch does not arrive. A desktop extension is an installable package that runs a Model Context Protocol (MCP) server, the piece that connects Claude to a system, locally on the employee's machine. It operates within the corporate network boundaries and uses the user's existing authenticated context. For that reason it requires no additional firewall rules and no VPN configuration. Priya can point colleagues to desktop extensions and leave the firewall and VPN settings as they are.